**Test plan: CMEK failure handling in a Messages API client**

A service that calls the Claude Messages API in a workspace with a customer-managed encryption key (CMEK) depends on a key held in the team's key management service (KMS). These cases use simulated responses to confirm that the service reacts properly when the key can't be used.

| Case | Simulated response | Expected behavior |
| --- | --- | --- |
| 1. Key disabled | 400, code `cmek_key_disabled` | Save the request and alert the key's owner. |
| 2. Key unreachable | 503, code `cmek_key_unreachable` | Retry the request. |
| 3. Key re-enabled after case 1 | Success | Resend the saved requests. |
| 4. Late outage symptoms | Success, then 503 | Report that the outage may have begun earlier. |

**Case 1.** Messages API requests return this error for as long as the workspace's key is disabled. The remedy is in the KMS.

**Case 2.** Anthropic couldn't reach the key, with a KMS outage as one possible cause. The error is retryable.

**Case 3.** Re-enabling the key restores access to the protected data, but requests that failed while it was disabled aren't retried. The test fails if the service assumes they will be replayed. Retention periods also kept running while the key was off.

**Case 4.** When the key becomes unreachable, requests that store data under it might still succeed for up to 1 hour. They then fail until Anthropic reaches the key again.

**Out of scope.** Jobs sent through the Message Batches API need no client retry for an unreachable key. That API retries the requests itself until the key is available or the batch expires.